# Following a Google Cloud Storage bucket in the Claude Console

Organizations that keep Enterprise Frontier Safeguards (EFS) data in their own Google Cloud Storage bucket track it with the same six Claude Console statuses that an Amazon S3 bucket uses. EFS is in beta, and it is available under the organization's agreement with Anthropic, such as the Internal use only terms, the Commercial Terms of Service and the Service Specific Terms.

**Finding the status.** Go to https://platform.claude.com/data-controls/retention, which is the Data retention page. Make sure **Organization** is selected at the top, then look for the bucket under **Storage destinations**.

**Before a workspace uses the bucket.** The **Test setup** step decides which of two labels appears. Until it passes, the bucket shows **Needs setup**. A bucket that has passed it and serves no workspace shows **Ready**.

**While a workspace uses the bucket.** The label is **Active** when a workspace is set to use it, and **Failed last check** when the most recent check didn't pass. A reassuring label is not proof that the bucket works, since an inconclusive daily check by Anthropic leaves the status and the last-checked time as they were.

**After workspaces leave the bucket.** A bucket that had a workspace and now has none shows **Draining**. The organization has to keep the bucket in place and leave Anthropic's access to it intact. **Deleting** means that Anthropic is finishing a delete of the storage destination, and a destination in that state can't be used.